**Is staying on Python 3.9 safe for a Claude API project?**

Remaining on Python 3.9 causes no breakage: `pip` just continues to select the final 0.x release of the `anthropic` Python SDK. What the project gives up is version 1.x. Getting there means retiring 3.9 from the `python:3.9` base image, the tox/nox envs, the CI matrix's `3.9` entry, the trove classifiers and `requires-python = ">=3.9"`, whichever of these exist. The interpreter floor that `anthropic` 1.x sets is Python 3.10+.